Match recaps for an amateur football league come from a small program that runs on a volunteer's laptop, in CI, and on a server. The volunteers have set up keyless authentication and want to retire their shared secret without guessing whether the switch worked.

For the Claude SDK and the `ant` CLI, moving off an API key takes two steps.

First, unset `ANTHROPIC_API_KEY` everywhere the code runs, which here means all three places. While the variable is set, the SDK and CLI use it and don't look for a CLI sign-in or Workload Identity Federation, so any spot they miss keeps using the key.

Second, check which credential the CLI now uses:

```bash
ant auth status
```

The volunteers should also look for a key passed to the SDK in the program's code, because such a credential comes before the environment variable.